Every so often, a podcast research agent pays for prompt cache writes in the middle of a session that had been reusing its cached prompt. The developer notices that this lines up with the moments when the API drops old search results.

This is the expected cost of tool result clearing, the `clear_tool_uses_20250919` strategy of context editing (beta header `context-management-2025-06-27`) on the Claude API. When the strategy removes content, cached prompt prefixes are invalidated, so each round of clearing brings cache write costs. The requests after it can reuse the newly cached prefix.

Since the write comes with every clearing, each one should remove enough to be worth it. The `clear_at_least` parameter sets a minimum:

```python
context_management={
    "edits": [
        {
            "type": "clear_tool_uses_20250919",
            "clear_at_least": {"type": "input_tokens", "value": 5000},
        }
    ]
},
```

The developer passes this to `client.beta.messages.create(...)` in the Python SDK, together with `betas=["context-management-2025-06-27"]`.